**Six questions before committing a command**

Before a Claude Code slash command is committed, its author can ask six questions about the frontmatter. Is the YAML free of syntax errors? Does the description stay under 60 characters? Is `allowed-tools` in the proper format? If `model` is set, is the value valid? Does `argument-hint` line up with the positional arguments? Has `disable-model-invocation` been applied appropriately? These checks form the Validation Checklist in the frontmatter reference of Anthropic's plugin-dev plugin.